**New to SPIFFE here. How does my identity token actually get into the Anthropic SDK? Do I have to run a sidecar?**

Not necessarily. For Workload Identity Federation with the Claude API, the SDK can obtain the JWT-SVID (your workload's signed SPIFFE token) by either of two routes.

The first is a file. The spiffe-helper sidecar utility keeps a fresh JWT-SVID in a file, and the SDK reads it. This takes the least code and works in every SDK language.

The second is a token provider that you pass to the SDK, which fetches the JWT-SVID from the SPIFFE Workload API with no spiffe-helper involved. It requires a Workload API client library in your application's language. Python (py-spiffe) and Go (go-spiffe) have mature ones. The Java SDK doesn't accept a token provider.